**Design note: identifier and optional columns for stored compliance activities**

This note covers a table that stores activities read from the Claude API endpoint `GET /v1/compliance/activities`, and explains four column decisions.

*Run and project keys.* A `meeting_notes_distributed` activity reports on the distribution of notes written by the Claude Meetings assistant. It carries `meeting_assistant_id` and `claude_project_id` as strings. The first is the tagged ID of the assistant run whose notes these are ("mtas_01HX..."). The second is the tagged ID of the Claude project receiving the notes ("claude_proj_01HX..."). Because the meeting's other records name the same project, both columns are indexed for joins.

*Distribution details.* The same activity has `destination`, holding `email` or `unspecified`, for where the notes were sent, and `visibility`, holding `owner_only`, `recipients` or `unspecified`, for who they were addressed to. `recipient_count`, the number of people the notes were sent to, is optional and nullable. The column allows null and never substitutes zero.

*Guest key.* In `meeting_assistant_updated`, `trusted_guest_id` matches the guest's tagged ID on `meeting_trusted_guest_added`. The column is nullable for two reasons. The value is set only for the actions `guest_trusted` and `guest_trust_removed`, and even then a guest without a lasting ID, such as a phone participant, has none.

*Grant principals.* `org_capability_grant_added` and `org_capability_grant_removed` identify who held a capability grant through two fields. `principal_id` is a string that may hold a workspace or role's tagged ID, an AWS account ID, or a Google Cloud project number, so it is stored as text beside `principal_type`. That type is currently `aws_account`, `google_cloud_project`, `rbac_role`, `workspace` or `unspecified`. More values may be added over time, so the column has no closed enumeration.